"I typed the name three times and nothing from Anthropic shows up," a freelance translator tells her brother. She has recently moved abroad, and she wants Claude on the iPhone she has owned for years.

The app she is looking for is Claude for iOS, normally found by searching the App Store for "Claude by Anthropic". When it cannot be located there, three explanations are possible: she may be in an unsupported region, her device may be unsupported, or her version of iOS may be unsupported.

Two of these are easy to investigate. For the region, the Claude Help Center covers where Claude can be accessed at https://support.claude.com/en/articles/8461763-where-can-i-access-claude. For the software, she can compare her phone's iOS version with the supported range, which is iOS 18.0 and above. The remaining possibility is the device itself.